A mistyped host or port in a route, a name that doesn't resolve, or a firewall or network policy in the way can each stand between the proxy of a Claude Enterprise MCP tunnel and your MCP server. Run those checks from the pod or container where the proxy runs. They are the steps to take when the proxy's log contains `upstream connection failed` or `DNS lookup failed`.